**Q: When the initiating-coverage skill assembles an equity research report, where do the tables come from and how many are there?**

They come from the Excel financial model. Step 2 of Task 5 (Report Assembly) of the initiating-coverage skill, part of the equity-research plugin in Anthropic's anthropics/financial-services GitHub repository, tells Claude to use its XLSX skill, a built-in skill for reading Excel files, to extract data from `[Company]_Financial_Model_[Date].xlsx`. The instruction is to create all 12-20 report tables with proper formatting. Five are named individually: Page 1 Summary Financials, Full Income Statement, Revenue by Product, Revenue by Geography and Comparable Companies. Another 7-15 additional tables make up the rest of the total.